`/comp-analysis`, part of Anthropic's HR plugin, instructs Claude to report compensation as percentile bands. The percentiles are the 25th, 50th, 75th and 90th, and each is given for base salary, equity and total compensation. The skill also tells Claude to include location adjustments and company-stage context, where company stage refers to startup, growth or public companies.